An operations analyst wants to trace a chart that Claude generated back to the conversation it came from. For most files this works, but for one the link is empty, and another points to a different conversation than the one where he first saw it.

Both results are expected in the Claude Compliance API. The metadata endpoint for files the assistant created via tool use, `GET /v1/compliance/apps/chats/generated-files/{claude_gen_file_id}`, returns `claude_chat_id`, the chat that the generated file belongs to. When several chats use the same file, the field names one of them, so it isn't a full list. When no chat is recorded for the file, it is null.

His report should handle a null value and shouldn't treat the returned chat as the only one using the file.